# Version reference: when Chat capabilities become available in Claude Desktop on 3P

Several abilities of Chat, the conversational surface in Claude Desktop on third-party (3P), depend on the app version installed on the device.

| Minimum version | What Claude can do in Chat |
| - | - |
| 1.44121.4 | Use skills, including as slash commands. |
| 1.52386.0 | Plugin hooks run in chats as they do in tasks. |
| 19.56994.0 | Search and read the user's other chats and tasks on the device without asking first. This can be turned off. |
| 20.3155.0 | Read, add to and update the user's memory outside a project, in notes shared with tasks outside a project. |
| 20.3155.0 | List, read and change live artifacts, designs and slide decks made by other chats and tasks on the device. |
| 20.10192.0 | Read memory across the project boundary, because projects share memory by default. |
| 20.12914.0 | Delete a note that it can update, when the user asks it to forget something. |

Some conditions sit alongside these version numbers.

- The skills may be user-created or come from organization plugins, plugin marketplaces and user-added plugins. A skill that runs scripts needs advanced file analysis, and plugin sub-agents do not run in Chat.
- Inside a project, Claude can read, add to and update the notes shared by that project's chats and tasks. Outside a project, memory is unused before 20.3155.0 and in Claude for Government.
- Shared memory is read-only across the boundary. Claude cannot change the user's memory from inside a project, or the projects' memory from outside one.
- Live artifacts are interactive pages that Claude can make. Designs and slide decks require Design and Slides to be turned on.